To report a single holding per security from a Schwab account, Claude sometimes has to sum several rows. The Claude for Financial Advisors plugin instructs it to total the quantities, the market values and the percentages, then record the merged holdings in `notes`. The duplication arises because Schwab gives a separate row for every way a security is held, for instance one row of type Cash and a second of type Margin.